Picking a number of thinking tokens in advance is unnecessary on Claude 4.6+ models. The recommended mode hands that choice to the model: Claude Sonnet 4.6, for instance, determines dynamically whether a prompt calls for thinking and how much to spend. This mode is called adaptive thinking, and it is the one to use in place of a token budget on Fable / Mythos 5/5.1/5.2, Opus 4.6+ and Sonnet 4.6+. Developers using the Anthropic C# SDK select it by setting the `Thinking` property of `MessageCreateParams` to a `ThinkingConfigAdaptive`.